A podcast network turns raw transcripts into episode pages with Claude, a current model from the 4.6 generation or later. The job has three parts: cleaning up the text, picking chapter breaks, and writing show notes. The developer wonders whether one request can cover all three.

Often it can. With adaptive thinking and subagent orchestration, in which Claude delegates work to specialized subagents defined as tools, Claude handles most multistep reasoning internally. This network has a catch, though: producers want to see the chapter breaks before any notes are written. Explicit prompt chaining fits that need. Chaining means breaking the task into sequential Claude API calls, and it remains useful when you must inspect intermediate outputs or enforce a specific pipeline structure. The developer makes the chapter breaks their own call, shows the result to a producer, and passes it into the call that writes the notes.